# Worked example: from ephemeral to persistent in MCP SEP-2322

This trace follows a tool call under MCP SEP-2322 (Multi Round-Trip Requests, Final, created 2026-02-03; the current specification supersedes it where they differ). The tool needs a GitHub username before starting, then runs as a Task. "Ephemeral" means the server keeps no state, and "persistent" means it holds state for a task.

1. The client sends `tools/call` with task metadata, `"task": { "ttl": 60000 }`.
2. The server answers with `inputRequests`, and that request is over.
3. The client retries with `inputResponses` holding only an unrequested key, `not_requested_info`. The exchange is still ephemeral, so the server returns `"resultType": "input_required"`. Its `inputRequests` has a `github_login` entry with method `elicitation/create`, `mode` `"form"`, a `message` and a `requestedSchema` requiring `name`.
4. The client sends another `tools/call`, independent of the earlier ones, whose `params` include both parts:

```json
"task": { "ttl": 60000 },
"inputResponses": {
  "github_login": {
    "action": "accept",
    "content": { "name": "example-user" }
  }
}
```

5. The server returns a task ID. It is now committed to keeping state for the task's duration and cannot revert to the ephemeral workflow, so everything further goes through the Tasks API.
6. The client polls `tasks/get` until the status is `completed`, then calls `tasks/result`.

The final result has `"resultType": "complete"`, `isError`, a `content` array, and `_meta` containing `"io.modelcontextprotocol/related-task"` with the `taskId`. Had the task still needed input, `tasks/result` would have returned `"resultType": "input_required"` and an `inputRequests` field.